A platform engineer named Dana runs the MCP Inspector on several machines and cannot predict where each one will put its tokens. The rule is the same for the web, CLI and TUI clients. Each process picks one secret store, once, the first time it needs it: the web backend at startup, the CLI and TUI on first use.

The order is fixed:

1. `MCP_INSPECTOR_SECRET_STORE`, if it is set to `keyring`, `file` or `memory`. In that case nothing is probed.
2. The OS keychain, if a probe reaches it.
3. A fallback, which the Inspector announces on stderr.

To make every machine behave alike, Dana sets the variable and skips the probe:

```bash
MCP_INSPECTOR_SECRET_STORE=file mcp-inspector --web
```

The `file` store is unencrypted unless she also supplies a key through `MCP_INSPECTOR_SECRET_KEY_FILE` (preferred) or `MCP_INSPECTOR_SECRET_KEY`.